The only copywriter at a regional plumbing company needs fresh text for search ads on Bing. He also worries that the page people reach after clicking says something different from the ad and is awkward on a phone. One skill in the Microsoft Ads Optimizer plugin, made by Automations.app and available in the Claude marketplace, handles both halves of that job. Named `microsoft-ads-ad-copy`, it drafts headlines and descriptions for Bing Search responsive ads. It also reviews landing pages on three points: message match, mobile usability and conversion clarity. Message match speaks to his concern about ad and page disagreeing, and mobile usability to the phone problem. The skill is one of the plugin's 11 read-only agent skills, so the headlines and descriptions arrive as drafts.